How many calls does a bakery's order-taking bot make to Claude during the morning rush? The owner's developer wants to see each request go by without editing any code. The Anthropic Python SDK logs through Python's standard library `logging` module, and the `ANTHROPIC_LOG` environment variable turns it on. Two values are accepted, `info` and `debug`.

Counting calls needs only `info`, which writes a line for each request:

```bash
export ANTHROPIC_LOG=info
```

When the question becomes what exactly was sent, raise the level:

```bash
export ANTHROPIC_LOG=debug
```

At `debug`, the SDK also logs request bodies, which means that the prompts appear in the logs. Debug logs can include credentials too, so they must be kept private. The developer should not paste that output into a public issue or a shared chat.